**`/update-config` context use in Claude Code 2.1.326**

`/update-config`, a Claude Code slash command, became much lighter in the terminal with version 2.1.326 (November 16, 2026). Its context use dropped from 93,000 tokens to about 13,000. The release made a related improvement to settings edits: when one was rejected, only the settings that had been changed were quoted.